**Events whose hook-specific output is just `additionalContext`**

For five hook events in the Claude Agent SDK for Python, the one thing a callback can add inside `hookSpecificOutput`, apart from `hookEventName`, is an optional `additionalContext` string. Those events are `PostToolUseFailure`, `Notification`, `SubagentStart`, `Stop` and `SubagentStop`. Fields like `permissionDecision` or `updatedToolOutput` are not part of their output. Each type is named after its event, as in `SubagentStartHookSpecificOutput`.

```python
async def on_subagent_start(input_data, tool_use_id, context):
    return {
        "hookSpecificOutput": {
            "hookEventName": "SubagentStart",
            "additionalContext": "The project uses Python.",
        }
    }
```